A contractor opens an unfamiliar mobile chat app and wonders what backend tooling Claude Code should be connected to. She sees a `convex/` directory and a `convex.json` file at the repo root. To the claude-automation-recommender skill in the Claude Code Setup plugin, those are signals to recommend Convex MCP, an MCP (Model Context Protocol) server for projects using Convex as the backend. The skill describes Convex as a reactive database, server functions, auth, storage and scheduling on one platform.

Its other signals are `convex` in dependencies; `useQuery`, `useMutation` or `useAction` from `convex/react`, which indicate a real-time or reactive UI; `convex/react-native` in dependencies for mobile; and `@convex-dev/agent` in dependencies for AI, chat or agent features. A mobile chat app like the contractor's could show several of these at once.